**Q: I've been pasting code into a browser chat and it's wearing me out. Did the Skyline developer try that before Claude Code, and how did it go for him?**

He did. Brendan MacLean, principal developer of the MacCoss Lab's protein analysis software Skyline, first experimented with Claude.ai in the browser. He would describe a problem, get a response, and copy a whole C# file back into his project. That limited him to contained problems he could describe without any reference to project code. "It became very laborious once changes became more incremental," he says. Every session felt like starting from scratch, because Claude.ai had no understanding of what Skyline was, how its components related, or what 17 years of development had established. He recognized the same problem from onboarding new developers.